**Where exactly can I omit `type:` in Anthropic's Ruby SDK v2, and where is it still required?**

In Ruby SDK v2, for Claude API version 2026-10-21, you can omit it in two places. A model instance whose required type has one possible value now defaults it:

```ruby
Anthropic::Beta::Sessions::BetaManagedAgentsTextBlock.new(text: "Hello Claude!")
```

The `type:` keyword of `client.beta.sessions.resources.add` has a default as well.

Hashes are different. A request written as a hash doesn't change and still needs its `type`, as in this beta Managed Agents call, where both the event and its text block carry one:

```ruby
client.beta.sessions.events.send_(
  session.id,
  events: [{type: "user.message", content: [{type: "text", text: "Hello Claude!"}]}]
)
```